**Our C# settings form saves everything at once, so each session update carries both `Agent` and `Budget`. Any risk when Managed Agents workflows are running?**

Yes, the whole save can fail. In Claude Managed Agents (beta), updating a session's `agent` (`Agent` in C# and Go) returns 400 with `"workflow_run_open"` while any workflow run is open, including a paused one. A workflow run is one execution of a multi-agent program that the agent wrote. The server rejects such a request in full, so the `budget` (`Budget` in C# and Go) change in it is lost too.

Keep the budget out of the request that carries the agent. Hold the agent update until every run has sent `workflow_run.status_ended`, whether the runs finish by themselves or you ask the agent to stop them.